The Anthropic SDK for PHP, which provides access to the Claude API from PHP applications, is installed with Composer, the dependency manager for PHP. One command adds it to a project:

```sh
composer require "anthropic-ai/sdk:^1.25.0"
```

The quoted argument combines the package name, `anthropic-ai/sdk`, with the version constraint `^1.25.0`. The project must run PHP 8.1.0 or later. A PSR-18 HTTP client is needed too, and Guzzle can be added when the project has none.